A community radio station's show-notes writer has a valid Okta Client ID and a registered key, yet Okta refuses its token request. The request body names only a grant type and a client assertion.

The service uses Workload Identity Federation, exchanging an Okta JWT for a short-lived Claude API access token, and Okta rejects `client_credentials` requests that include no granted scope. The form data in the Python request needs one:

```python
data={
    "grant_type": "client_credentials",
    "scope": "anthropic.access",
    "client_assertion_type": "urn:ietf:params:oauth:client-assertion-type:jwt-bearer",
    "client_assertion": build_signed_client_assertion(),
}
```

Here `build_signed_client_assertion()` is the developer's own function that signs the assertion JWT, and `anthropic.access` is an example name. Two things must back the scope up on the custom authorization server: the scope has to exist there, and an access policy must contain at least one rule allowing this service app to request it.